A first-year investment banking analyst has notes on five rival companies and one slide to compare them with the client. She wants to know what belongs on it.

The Content Mapping Reference (`slide-templates.md`) in the pitch-deck skill of the Pitch Agent plugin, in Anthropic's anthropics/financial-services GitHub repository, describes the typical competitive landscape slide. Its core is a comparison table with competitors as columns. One group of rows covers features or capabilities. Another covers financial metrics: revenue, growth and market share, if those are available. Key observations or positioning notes complete the slide.

To fill it, she gathers the list of competitors, each one's features or capabilities, any financial metrics, and the time period those figures cover. These are typical requirements. Her template may vary, and the reference says always to follow the template's actual structure.